"The path to an AI-native SDLC", Anthropic's article of December 17, 2026, defines its fifth prerequisite as being set up technically for success. Tests and the build run with one command, so Claude can check its own work. A code check that people repeat by hand should be turned into a verification skill. Claude can also query at least one internal system through a tool the team designed, such as an MCP server, which gives it internal knowledge of the stack, company and domain.